The value of `x-mcp-header`, the annotation that exposes a tool parameter as an `Mcp-Param-{Name}` HTTP header, is checked by the client under Model Context Protocol (MCP) SEP-2243 (Streamable HTTP transport, created 2026-02-04). A client MUST reject a tool definition containing any of these:

```text
"x-mcp-header": ""
"x-mcp-header": "My Region"
"x-mcp-header": "Region:Primary"
"x-mcp-header": "Région"
"x-mcp-header": "Region\t1"
```

In order, the faults are an empty value, a space, a colon, a non-ASCII character and a control character. The SEP is Final, and the current MCP specification is authoritative.